**I'd love to page our on-call engineer the moment someone at Anthropic opens our data. Can the Access Transparency feed drive that?**

The feed isn't meant for real-time alerting. Access Transparency's `anthropic_access` events (human views) and `cmek_preserve` events (content preserved past standard retention) arrive in the Compliance API Activity Feed within 2 business days of what they record. An alert could therefore describe something that happened up to 2 business days earlier.

Two timestamps help you read an event. `accessed_at` gives the time of the access itself, or of the preservation on a `cmek_preserve` event. `created_at` gives the time Anthropic recorded the event, which usually becomes visible shortly afterward.